**I keep reading that HTTP mocks need `httpx2.alias_httpx()` under `anthropic` Python SDK 1.x. Is that true of every kind of mock?**

No. The alias, which makes `import httpx` resolve to the SDK's new HTTP layer `httpx2`, is for tools that work by patching `httpx`, such as `respx`, `pytest-httpx` and `vcrpy`. A transport-level fake, where you build a client around a mock transport and supply the handler yourself, needs only its import swapped from `httpx` to `httpx2`:

```python
import httpx2

def handler(request: httpx2.Request) -> httpx2.Response:
    ...

fake_client = httpx2.Client(transport=httpx2.MockTransport(handler))
```

The swap itself is required. An old `httpx` client passed as `http_client=` raises `TypeError` at construction in 1.x.